**Do you need to act when auto mode denies changed calls?**

Often the only step is responding to a permission prompt, should one appear. Claude Code lets Claude send every denied call a second time, which gives the server a chance to review it. The exception is a reply in which Claude reports that auto mode was unable to check the call; then you have to step in. This applies to auto mode denials caused by a hook or mod modifying input after review, worded `a hook changed this call's input after auto mode reviewed it`.